If a workspace is already at its limit of active API keys, a request to turn a disabled Claude API key back on can fail with HTTP 400. The status alone doesn't say whether the workspace limit or the organization limit was reached, because Enable API Key (`POST /v1/organizations/api_keys/{api_key_id}/enable`) uses 400 for both. For the workspace case, `error.details.error_code` holds `workspace_api_key_limit_exceeded`.